An app that only needs to list Zoom roles, see the members of a given role and fetch a role's information uses three read APIs: Get role information, List members in a role and List roles. The classic OAuth scope whose list consists of exactly those three is `role:read:admin`. The oauth skill of the Zoom plugin for Claude, found in anthropics/knowledge-work-plugins, records this in its classic scopes reference.